**What Meeting SDK and RTMS bots can access and do**

According to the Zoom plugin's Meeting SDK Bot (Linux) guide, a Meeting SDK bot receives raw audio, video and share through the SDK. It has full recording control, covering local, cloud and raw recording, and it can send chat messages and reactions. An RTMS bot, the guide's read-only alternative, receives audio, video, text, share and chat over WebSocket, but it has no recording control and cannot interact with the meeting.